Most subagents in a Claude Agent SDK application begin without the parent agent's conversation history, but one kind receives a copy of the conversation up to the moment it starts. Claude creates this kind by calling the Agent tool with `subagent_type: "fork"`. No setup is needed in the application from Claude Code v2.1.302 onward. A subagent started with the copied conversation is called a fork.